**Finding out who a Skill belongs to**

A Skill in the Claude API can have four origins. A user may have written it, keeping it private to their workspace (`"custom"`). Anthropic may have published it as a shared, read-only Skill (`"anthropic"`) or as a sample (`"anthropic_example"`). It may also have been resolved from a plugin that is installed (`"plugin"`). The Skill object, such as the one returned by `POST /v1/skills`, reports the origin in the `type` of its `source` object, that is, `source.type`.